**Is there a separate event for adding a plugin to a Claude Tag Bundle, versus changing its repos or instructions?**

All three share one Activity Feed event. Whether the instructions, the repositories, or the plugins of a Bundle change, the feed records `ccr_agent_proxy_profile_updated` ("proxy profile" is the feed's term for a Bundle). To see which Bundle was edited, read `profile_id`, which holds the Bundle's `id`. The other Claude Tag `ccr_agent_proxy_` events carry that field too, except for some replaced secrets, so your code should tolerate its absence there. The Claude Tag API is a beta feature that only Claude Enterprise organizations can use.